Importing `Anthropic.Models.Messages` alone does not bring the Batch API types into scope in a C# project that calls the Claude API. Anthropic's official C# SDK organizes its types by namespace, and the batch types sit one level deeper than the ordinary non-beta message types. The directive that is missing in that case names `Anthropic.Models.Messages.Batches`.

```csharp
using Anthropic.Models.Messages.Batches;
```